**While debugging I'd love to read back the refresh token I saved and compare it with the one in my notes. Which Managed Agents call returns it?**

None does. In Claude Managed Agents, a vault is a store of credentials that Anthropic manages for you, and the secret fields you supply are write-only. That covers `refresh_token` along with `access_token`, `token`, `client_secret` and `secret_value`. You can send these values in, but no API response ever includes them, so a read-and-compare check is not possible.

If you are debugging an MCP (Model Context Protocol) server login, look at the session's events instead. An invalid vault credential for a declared MCP server produces a `session.error` event that describes the authentication failure.